**Q: My team runs on Google Cloud. Is there any structured training from Anthropic on using Claude there?**

Yes. Claude Academy has a course titled "Claude with Google Cloud's Vertex AI". It is organized into these modules, in order:

1. Accessing Claude with the API
2. Prompt evaluation
3. Prompt engineering techniques
4. Tool use with Claude
5. Retrieval Augmented Generation
6. Features of Claude
7. Model Context Protocol
8. Agents and workflows
9. Final assessment

The first module includes a Vertex AI Setup lesson, and the course then moves from making requests through prompting, tools and retrieval to agents. The last module is a final assessment quiz rather than a new topic.